Changing how the Anthropic TypeScript SDK calls `fetch` doesn't require replacing the function. You can supply `RequestInit` options at client creation or for a single request, and the request-specific ones win over the client's. Routing traffic through a proxy uses the same mechanism, though the proxy option differs by runtime. The object that carries all of these settings is `fetchOptions`, shown here with Bun's proxy option:

```typescript
const client = new Anthropic({
  fetchOptions: {
    proxy: "http://localhost:8888"
  }
});
```